**Code review: Claude Code configuration for releases and typechecks**

The pull request adds `.claude/skills/release/SKILL.md`:

```markdown
---
name: release
description: Cut a new release. Bumps the version, writes the changelog entry, tags it and pushes the tag so CI can publish.
---
1. Make sure you're on main with a clean tree. If not, stop and ask.
2. Run `pnpm changeset version` and commit the result.
```

**Comment 1, approved.** A skill is a saved procedure or piece of team knowledge, and our release process belongs in one because a model can't know it. As you add the remaining steps, include only what Claude couldn't find on its own, the same rule we follow for `CLAUDE.md`.

**Comment 2, blocking.** Cutting a release has side effects, and as written Claude could start this skill itself. Add `disable-model-invocation: true` to the frontmatter so that it runs only when someone types `/release`.

**Comment 3.** `CLAUDE.md` never says how to confirm work. We already have a typecheck, and the command that runs an existing check is the most useful line that file can hold. Add `pnpm tsc --noEmit`. Tests, a linter or a build's exit code also count as checks, provided Claude can read the result.

**Comment 4.** To have Claude Code enforce the typecheck, add a `Stop` hook in `.claude/settings.json`. It runs when Claude tries to end its turn, and exit code 2 sends Claude back to work:

```json
{
  "hooks": {
    "Stop": [
      {
        "hooks": [
          { "type": "command", "command": "pnpm tsc --noEmit 1>&2 || exit 2" }
        ]
      }
    ]
  }
}
```

The harness applies this, with exceptions such as structured output matching your schema and the block limit: after eight blocked stops in a row with no tool call between them, Claude Code overrides the next block and ends the turn.